**For the Zoom Meeting SDK in Unreal, is role `0` the host? And do I copy the role from Zoom Marketplace like the credentials?**

Neither is correct. The Unreal Meeting SDK environment variables reference in the partner-built Zoom plugin (GitHub repository anthropics/knowledge-work-plugins) defines `ZOOM_ROLE` as the signature role, with `0` meaning attendee and `1` meaning host. It is a required variable.

Its value comes from your app's business logic, so your application decides whether a participant gets the attendee role or the host role. Zoom Marketplace is where the reference says to find `ZOOM_SDK_KEY` and `ZOOM_SDK_SECRET`, under the Meeting SDK app's App Credentials. Starting a meeting as host also calls for `ZOOM_ZAK`, the host authorization token.